**We type-annotate everything. Which Python SDK types cover MCP connector requests, and how do I pin tools with them?**

Import `BetaRequestMCPServerURLDefinitionParam` for server entries and `BetaMessageParam` for messages from `anthropic.types.beta`. A server entry carries `"type": "url"`, `url`, `name` and `authorization_token`. Pinning (beta) takes two requests: read the `mcp_tool_listing` block from an unpinned one, then copy each tool's `name`, `description` and `input_schema` into the toolset.

```python
import anthropic
from anthropic.types.beta import (
    BetaMessageParam,
    BetaRequestMCPServerURLDefinitionParam,
)

client = anthropic.Anthropic()
servers: list[BetaRequestMCPServerURLDefinitionParam] = [
    {
        "type": "url",
        "url": "https://example-server.modelcontextprotocol.io/sse",
        "name": "example-mcp",
        "authorization_token": "YOUR_TOKEN",
    },
]
messages: list[BetaMessageParam] = [
    {"role": "user", "content": "What tools do you have available?"},
]

first = client.beta.messages.create(
    model="claude-opus-5-6",
    max_tokens=1024,
    betas=["mcp-client-2026-09-15"],
    mcp_servers=servers,
    tools=[{"type": "mcp_toolset", "mcp_server_name": "example-mcp"}],
    messages=messages,
)
listing = next(b for b in first.content if b.type == "mcp_tool_listing")

second = client.beta.messages.create(
    model="claude-opus-5-6",
    max_tokens=1024,
    betas=["mcp-client-2026-09-15"],
    mcp_servers=servers,
    tools=[
        {
            "type": "mcp_toolset",
            "mcp_server_name": "example-mcp",
            "tools": [
                {
                    "name": t.name,
                    "description": t.description,
                    "input_schema": t.input_schema,
                }
                for t in listing.tools
            ],
        },
    ],
    messages=messages,
)
```

The `mcp-client-2026-11-21` header also supports pinning.